**Doesn't the Claude TypeScript tool runner skip tools on a bad turn? Why would I look at `stop_reason` myself?**

Releases of `@anthropic-ai/sdk` before 0.121.0 run that turn's tools anyway. When streaming with the beta tool runner (`client.beta.messages.toolRunner`, `stream: true`), inspect `stop_reason`, the field that says why a turn ended, after every turn:

```typescript
const message = await messageStream.finalMessage();
console.log(message.stop_reason);
```

Here `messageStream` is the stream that the runner yields for one turn. Three outcomes call for stopping: `max_tokens` on a turn that includes a `tool_use` block, `refusal`, and `schema_enforcement_failed`. Do the check inside the outer `for await` loop over the runner, and break or throw there, so that you exit before the tools execute.